**Risk detection flagged one of my agents in self-hosted Claude Managed Agents. Where can I see why, and does it tell me what to do about it?**

Both answers are on the **Risk detection** page in your server's console. After a check ends, that page has a row for each risk and agent. Select the risk you care about, and then select a session.

The session view gives you three things: the finding, the evidence for it, and a recommended fix. When several rows are listed, the high-risk ones are placed first, so working from the top of the page takes you through those before the rest.